A software architect suspects that good results with AI coding tools usually come from one easy corner of a codebase. Before recommending a trial, he wants an example that touched several kinds of system. Medgate's three-month pilot of Claude Code is reported to have done so. Anthropic's case study says the pilot at the European telemedicine provider delivered results across multiple technology areas, and it names three: analytics platforms processing patient interactions, backend systems, and complex integrations with external healthcare systems. Four teams and approximately 15 engineers took part, working with the Swiss consultancy OWT. The integrations matter at Medgate because patients reach doctors through integrations with healthcare systems as well as through mobile apps and phone consultations.